A developer moving a Zoom app to a newer release of `@zoom/rivet` is told to follow the standard SDK upgrade workflow, found at `general/references/sdk-upgrade-workflow.md`. The pointer comes from the Rivet versioning and compatibility reference, one of the files in the rivet-sdk skill. That skill belongs to the Zoom plugin, a Claude plugin built by a partner and published in anthropics/knowledge-work-plugins on GitHub, where the reference sits under `partner-built/zoom-plugin/skills/rivet-sdk/references/`.